**Native selection keys for Claude Code fullscreen rendering**

`Fn`, `Option`, and `Shift` are the keys that let your terminal handle one selection itself in Claude Code's fullscreen rendering (a research preview). Hold the key while you click and drag:

* **Terminal.app**: `Fn`
* **iTerm2**: `Option`
* **VS Code, Cursor, and Devin Desktop**: `Shift`, or `Option` on macOS with `terminal.integrated.macOptionClickForcesSelection` enabled
* **Most other terminals**: `Shift`

Copy shortcuts like `Cmd+C` then work on the selection. Claude Code shows the correct key in its on-screen hint. Over SSH or inside tmux it can't always detect your terminal, so the hint lists candidate keys instead.